**Model of an inline agent**

An inline agent is one that a dynamic workflow defines for itself in Claude Managed Agents (beta). Its model is that of the agent the session runs, so under a session agent on `claude-opus-5-6` each inline agent also uses `claude-opus-5-6`. For part of a workflow run to use another model, create those agents as agents with that model and list them in the `predefined_agents` list of `workflows`. This applies to the `multiagent_20261001` type, which Amazon Bedrock doesn't provide.